**Q: I haven't moved off the older Intuit QuickBooks connector in Claude yet. I assume I can still send invoices with it for now?**

Yes, until the connector stops working in January 2027. The Claude changelog of December 7, 2026 says that up to that point the older Intuit QuickBooks connector can still send invoices, estimates and payment links. It can also still get reports, bills, customers, payroll and loan details. The connector is retiring, and the way to keep using QuickBooks in Claude is to switch to the new Intuit QuickBooks plugin that replaces it.